**Isolation technologies for Claude Code and Agent SDK agents compared**

Four isolation technologies trade off security strength, performance, and operational complexity differently.

| Technology | Isolation strength | Performance overhead | Complexity |
| - | - | - | - |
| Sandbox runtime | Good (secure defaults) | Very low | Low |
| Containers (Docker) | Setup dependent | Low | Medium |
| gVisor | Excellent (with correct setup) | Medium/High | Medium |
| VMs (Firecracker, QEMU) | Excellent (with correct setup) | High | Medium/High |

The "excellent" ratings for gVisor and VMs hold only when they're set up correctly.